**`downloads.claude.ai` and `storage.googleapis.com` in Claude Code**

`downloads.claude.ai` serves four purposes for Claude Code: plugin executable downloads, the native installer, the native auto-updater, and update version checks. `storage.googleapis.com` provides the plugin install counts and metadata displayed in `/plugin`. On Claude Code versions prior to 2.1.116, the native installer and native auto-updater use `storage.googleapis.com`, which gives that host a second role on those older releases.